**Q: I run Claude Code in a separate terminal, outside my editor. I was about to add `autoConnectIde` to `~/.claude/settings.json`. Right place?**

That's the wrong file. `autoConnectIde` has the scope `Global config`, which means Claude Code keeps it in `~/.claude.json` rather than in a settings file. The key connects Claude Code automatically to a running VS Code or JetBrains IDE from an external terminal, so it does match your setup.

A related key lives in the same place: `autoInstallIdeExtension` lets the `/ide` command install the IDE extension from an external terminal. It is also a global config key, so set both in `~/.claude.json`.